**Briefing: the limits month-end-prep places on Claude**

The month-end-prep skill, part of Anthropic's Small Business plugin, restricts what Claude may do while closing a month's books. Four restrictions are approval gates.

1. **Filed months are off limits.** Reconciliation is never run on a month that has been filed, so Claude confirms that the books are still open before it pulls data.
2. **The owner edits the ledger.** Claude never voids or modifies a ledger transaction directly. It surfaces flags, and the owner makes any changes in the ledger.
3. **Sign-off precedes output.** Claude always pauses at Step 6, the owner sign-off, before producing outputs. Each unresolved flag must be acknowledged or explicitly skipped.
4. **Personal data stays out.** Per-person pay, SSNs and bank numbers are never reproduced in the close package beyond the journal totals.

Delivery has limits as well. An owner whose output preference is docx or md gets the close content as a DOCX or markdown file. A notion preference yields a Notion page in a named destination, and nothing is overwritten. A canva preference yields a fresh Canva Doc on every run, named with the date, with tables converted to lists. Where Notion or Canva is not connected, Claude delivers the visual HTML artifact and explains why. The packet's xlsx and PDF files stay in their own formats.

Follow-up is capped too. In Step 9 Claude gives one line on what closed and what remains open, then makes no more than three offers and never repeats one that the owner declined in the session. "Cash forecast" runs `cash-flow-snapshot`, and "Build me a report" runs `report-builder`. "Taxes" runs `/tax-prep` when quarter or year end is near, and it is offered only if the business context says Country is US, since that chain's tax math is US federal.